**Decision guide: Sign Out User returned HTTP 403**

A call to `POST /v1/organizations/users/{user_id}/sign_out`, the Sign Out User endpoint of the Claude platform's beta organization Users API, can be refused with one of six documented error codes. Two of them, `cannot_sign_out_primary_owner` and `cannot_sign_out_self`, arrive with HTTP status 400. The other four arrive with 403, and the `error_code` value tells which case applies.

**If the code is `cannot_sign_out_managed_member`,** the member has the `managed` role and the API key or token in use cannot sign them out. Read the error message, because it says which keys and tokens can.

**If the code is `cannot_sign_out_owner`,** the member is an owner or has owner permissions, and the API key or token in use cannot sign them out. Check whether the organization is a Claude Enterprise organization. In that case, an API key with the `write:members` scope is able to perform the sign-out.

**If the code is `cannot_sign_out_membership_admin`,** look at the person behind the credential. The member is a membership admin, and the person whom the API key or token belongs to is not allowed to sign out membership admins.

**If the code is `cannot_sign_out_privileged_member`,** the limit lies with the OAuth token used for the request. That token cannot sign out a membership admin, and it cannot sign out a member whose roles grant owner, user management, or identity and access management.

A membership admin appears in both of the last two cases. One describes what the credential's person is allowed to do, and the other describes what the OAuth token can do.